**Is changing one line to `mode: closed` enough?**

*My `cma-values.yaml` has `egress.mode: publicInternet`. I assumed I'd swap that word for `closed` and keep the rest. Self-hosted Claude Managed Agents, Kubernetes.*

Don't edit just the one line. Replace the entire `egress` block, which controls what the sandbox pods can reach, with this version:

```yaml
egress:
  mode: closed
  closed:
    hosts:
      - name: cma-server.cma-server.svc
        address: 10.96.0.20   # your server's address
  cmaServer:
    pods:
      namespace: cma-server
      matchLabels:
        anthropic.com/role: server
    port: 8400
```

The `10.96.0.20` is a placeholder for your own server's IP, which a `closed` sandbox needs because it has no DNS. The `cmaServer` part opens the path to your servers on port 8400. If your server values set `earlierNames: true`, the Service in `name` is `cma-onprem`. Applying this to an existing install permanently deletes every session's `/workspace` files, so copy what you need beforehand.